**I'm comparing models for a Claude support chatbot in a spreadsheet, and I planned to drop any row with high base latency. Is that a fair filter?**

It can be too strict if the chatbot streams its responses. Base latency is only part of what a customer experiences. When text is displayed progressively, the customer reads the early part of the answer while the rest is generated, and that mitigates the impact of longer processing times. In some cases, this makes it possible to use a more advanced model that has a higher base latency. The phrase "in some cases" matters, since streaming doesn't guarantee that every slower model becomes suitable. Keep those rows and judge them with the Anthropic Streaming API and chunk-by-chunk display in place.